Paying more will not buy a larger window or a longer synchronous response among four current Claude models. A team that outgrows 128K output tokens on the synchronous Messages API with Claude Sonnet 5.6 meets the identical ceiling on Claude Opus 5.6 and Claude Fable 5.2. Prompts have no extra room there either, since all three hold 1M tokens. Claude Haiku 5.5, the cheapest of the group, matches both numbers. These shared limits are known as the context window (1M tokens) and max output (128K tokens).